Create Session with `initial_events` and Send Events, both in the Claude Platform's beta Bedrock API, can wait for the sandbox when the session has no S3 resource and no S3 skills folder. Under those two conditions together, either request can fail if the sandbox does not start. The requests in question are these:

```
POST /anthropic/v1/sessions
POST /anthropic/v1/sessions/{session_id}/events
```